Hiro administers Claude Desktop on third-party (3P) for a fintech's engineering group. He wants engineers to be able to pay for quicker responses on Claude Opus 5 when debugging, while Claude Sonnet 5 stays at standard speed.

Fast mode, which speeds up some Claude models at equal quality and a higher per-token cost, is offered model by model. On version 20.10192.0 or later, this configuration does it:

```json
{
  "inferenceModels": [
    { "name": "claude-opus-5", "supportsFastMode": true },
    "claude-sonnet-5"
  ]
}
```

The Opus entry is an object so that it can carry `supportsFastMode`. The Sonnet entry is a plain ID string and is unmarked, so users get no fast mode for it. The option applies to Code sessions, where users switch it on themselves. Because `claude-opus-5` comes first, it is also the default model. Hiro's provider must offer fast mode for that model.